**Q: I sent a small follow-up in my Claude project and it started a whole new thread instead of continuing the one that did the original change. Am I stuck with its choices?**

No. Claude decides where each message in the project conversation goes, but if it routes something differently than you wanted, say so in plain words. You can tell it to reuse an existing thread for follow-ups, or to answer in place instead of starting a thread.

In your case, write something like "Reuse the existing thread for follow-ups." Threads are what Claude starts to carry out tasks in Claude Projects, which are in public beta on Pro, Max, Ultra, Team, and Enterprise plans.